**The 20-second threshold for Salesforce API calls**

Twenty seconds is the point at which a Salesforce API request starts to count as long-running, and a request lasting exactly 20 seconds is included. No more than 25 requests of that kind may be running at once. Anthropic's salesforce-api skill, in the anthropics/claude-tag-plugins repository, records this among the hard limits that matter for API work, as the cap on concurrent long-running requests.